Claude ran code, wrote a file, and the code execution tool result on the Claude API shows no `file_id` for it. If the file was saved somewhere other than `$OUTPUT_DIR` (the capture directory for each Bash command), it was not returned, but it is still in the sandbox container. To get it, send another request that carries the earlier container's ID in the top-level `container` parameter, and tell Claude to copy the file into `$OUTPUT_DIR`. This technique is container reuse, and it works while the container is unexpired.